**Q: I thought structured outputs on the Claude API meant I'd always receive complete JSON. Why did my parser choke on a half-finished object?**

Look at that response's `stop_reason`. Structured outputs, where you send a JSON schema in `output_config.format`, come with a condition: read the JSON when `stop_reason` is `end_turn`. With any other stop reason, the JSON can be incomplete or absent altogether. When the condition holds, the JSON is in the last `text` block of the response's `content`. In Python, with `response` returned by `client.messages.create`:

```python
import json

if response.stop_reason == "end_turn":
    texts = [block for block in response.content if block.type == "text"]
    data = json.loads(texts[-1].text)
else:
    print(f"Not parsing: stop reason was {response.stop_reason}")
```

The check runs before parsing, so a partial object never reaches `json.loads`.